Turning a webhook endpoint off, or turning it back on after the API disabled it, cannot be done from Terraform and requires using the API. What the Anthropic Terraform provider offers is a way to see whether deliveries are being sent to the endpoint, reported as "enabled" or "disabled". That value appears in the `state` attribute of each item returned by the `anthropic_beta_organization_webhooks` data source.